When a skill in Claude for Financial Advisors needs findings from an asset manager's published research, for example Capital Group's, it hands its topics to a helper. That helper searches a single connected research platform and sends back finished entries holding each topic's findings. Within this Claude Cowork plugin for advisors, the helper goes by the name research-read.